**The batch tool pattern**

The batch tool is a special tool that a developer defines for Claude, and its input is a list of other tool calls to execute. The Claude Academy course "Claude with Google Cloud's Vertex AI" teaches it as the solution for cases where Claude spreads independent tool calls across separate responses. The course openly calls it a workaround: it tricks Claude into making multiple tool calls at once by letting Claude place them all inside a single call to the batch tool.